# How Embedding-Based Tool Search Ranks Tools

The Claude Cookbook recipe "Tool search with embeddings", published November 24, 2025, finds tools for Claude by comparing meanings instead of keywords. It is written in Python. Each tool definition is first turned into text and encoded as an embedding, a vector of numbers that captures meaning, by SentenceTransformer's `all-MiniLM-L6-v2` model. Those vectors are stored in `tool_embeddings`, in the same order as the definitions in `TOOL_LIBRARY`. The function `search_tools(query, top_k=5)` then ranks the tools for a request in three steps.

```python
query_embedding = embedding_model.encode(query, convert_to_numpy=True)
similarities = np.dot(tool_embeddings, query_embedding)
top_indices = np.argsort(similarities)[-top_k:][::-1]
results = []
for idx in top_indices:
    results.append({"tool": TOOL_LIBRARY[idx], "similarity_score": float(similarities[idx])})
return results
```

The first line encodes the natural-language query with `embedding_model`, the very model that encoded the tools, which places the query and the tools in one vector space.

The second line scores closeness. The intended measure is cosine similarity, and a plain dot product delivers it here because SentenceTransformer returns normalized embeddings.

The third line selects the winners. `np.argsort` orders the indices from lowest score to highest, `[-top_k:]` keeps the highest ones, and `[::-1]` reverses them so that the best match comes first. Every result pairs the tool's definition with its score as a Python float.

A test with the query "I need to check the weather" and `top_k=3` returned `get_weather` at 0.560, `get_forecast` at 0.508 and `get_air_quality` at 0.401. The query named none of these tools exactly; they were matched by meaning.